**Q: My understanding is that nobody has confirmed a scheduled morning-plant-pulse run can actually publish the dashboard. Is that so?**

Yes. The morning-plant-pulse skill in the Claude for Manufacturing plugin says outright that whether an unattended, scheduled session can publish is unverified. It handles the uncertainty by checking on every run for the two tools that publishing relies on, `Artifact` and `ArtifactData`. When they are absent, the run falls back instead of updating the Operations Command Center dashboard, and it reports that the dashboard was not updated. The skill also has the run never claim that a scheduled run published.